A developer wiring up sub-agents on the Claude API may only say, "Pick something cheap," or "I need a fast model." Both words resolve to `claude-haiku-5-5`, the ID for Claude Haiku 5.5. The result is identical when the developer says "haiku" without a version, specifies "haiku 5.5", or adds an attribute, as in "newest haiku" or "latest haiku".